**How many repositories a Claude Tag Bundle update can add**

A list that you add to may contain up to 1,000 distinct entries, and the Bundle may hold access in up to 32 GitHub organizations and personal accounts. Within any one GitHub organization or personal account, the ceiling is 5,000 individually named repositories with write access and 5,000 read-only repositories. These caps are enforced only when an update adds an entry. Exceeding one makes the beta Claude Tag API (Claude Enterprise only) return `400` with `repository_limit_exceeded`.